To store a new person, a conversation or a note in Bondery without creating a duplicate, the Bondery plugin for Claude runs a search before anything is saved. When important dates are involved, the entire list is replaced as one. This work requires Full access and is carried out by the plugin's skill named remember.